The installation preference controls how the Salesforce in Claude plugin is distributed to groups in a Claude organization. A Primary Owner or Owner finds Salesforce Marketplace and picks one of three options for the groups that should use the plugin: installed by default, available for install, or required. This happens after a Salesforce admin has completed the access request. The plugin is in beta on all paid plans for Salesforce-approved organizations.